**We took the launcher out of an SSH host's managed settings, and users are now asked whether to continue without it. That's temporary, right? They can switch back later?**

No, the move is permanent for that session. In Claude Desktop 18.57950.1 or later, the card `Continue without your organization’s launcher?` appears when the host's managed settings named the launcher that started the session, now name none, and `claudeCodeProcessWrapperEnabled` is still on. It replaces the card "This session needs your organization's launcher".

A user who selects **Continue without launcher** permanently moves that SSH remote session to the AWS or Google sign-in on the host. The session is then outside any sandbox that the launcher set up.